**Q: Quotes always rest on assumptions. Which ones does Claude for Manufacturing leave in the customer's copy?**

The test is whether the recipient needs the assumption or whether it reveals pricing policy. One the recipient needs stays in the outbound document. The plugin's example is a delivery location: "priced for delivery to your Fairview dock". An assumption that exposes policy moves to the internal cost sheet, and the example there is "no customer was named, so the default margin applies". On the internal sheet that note is just as useful to the estimator, and the customer learns nothing from it.